**A warehouse export that lost some rows**

A food-ingredients company on Claude Enterprise copies usage into its data warehouse every night. The job calls the Claude Enterprise Analytics API with a product filter of `chat_cowork_unified`. The lab staff's numbers have shrunk, though they use the Claude Science plugin as much as ever.

As of December 18, 2026, some Claude Science plugin use counts under the `science` product instead of `chat`, `cowork`, or `chat_cowork_unified`. This applies to the Usage and Cost Analytics API and to the usage and cost reports of the Claude Enterprise Analytics API.

A filter that lists any of those three products should add one more value:

```text
science
```

Earlier usage didn't move, so older rows keep their original product. The `science` product also covers the Claude Science app, so that usage joins the export too.